**Q: I run throwaway tasks with the Claude Agent SDK and don't want a transcript saved locally. I set `persistSession` in TypeScript; how do I do it in Python, and does it leave the disk totally clean?**

The two languages use different switches. TypeScript skips the local transcript when the `persistSession` option is `false`. Python does it through a variable in the `env` option: set `CLAUDE_CODE_SKIP_PROMPT_HISTORY` to `1`.

```python
options = ClaudeAgentOptions(
    env={"CLAUDE_CODE_SKIP_PROMPT_HISTORY": "1"}
)
```

As for a totally clean disk, no: some session files are still saved even with the transcript skipped. There is also a trade-off in either language, which is that you can't resume the session afterward.